# Two ways to reach Claude on Amazon Bedrock from Claude Code

Claude Code can send model requests to Amazon Bedrock through the Invoke API or through Mantle. Mantle is an Amazon Bedrock endpoint that serves Claude models in the native Anthropic API shape instead of the Invoke API's shape. A team that already runs Claude Code on Amazon Bedrock will find that some of its setup carries over to Mantle and some does not.

**What carries over.** Mantle works with the same AWS credentials as the rest of Amazon Bedrock. It also uses the same `awsAuthRefresh` configuration, the setting that Claude Code runs again when a request finds the credentials expired.

**What does not carry over: permissions.** The standard IAM policy for Claude Code grants actions with the `bedrock:` prefix, such as `bedrock:InvokeModel`. Mantle defines separate actions under `bedrock-mantle:`, so that policy does not cover it. The IAM identity needs `bedrock-mantle:CreateInference` to run inference and `bedrock-mantle:CountTokens` to count tokens.

**What does not carry over: model names.** A Mantle model ID begins with `anthropic.` and carries no version suffix. Two examples are `anthropic.claude-sonnet-5` and `anthropic.claude-haiku-4-5`. A correctly formed ID is not enough by itself, because the models that an account can use on Mantle depend on what its organization has been granted.

**Auto mode on Amazon Bedrock.** When Claude Code runs on Amazon Bedrock in auto mode, its default behavior is to ask Amazon Bedrock to check Claude's actions before those actions run. Subagents have exceptions: Claude Code does not request the checks for subagents on Sonnet 4.5, Opus 4.1 or older models, and checks for subagents on Haiku 4.5 and Opus 4.5 need Claude Code v2.1.341 or later.